**I write really thorough descriptions for my Claude tools, since I assumed that's metadata and costs nothing. True?**

That assumption is wrong: the descriptions are billed. Everything in the `tools` parameter of a Claude API request, meaning tool names, descriptions and schemas, is sent to the model and counted as input tokens.

Two kinds of content block add tokens as well. `tool_use` blocks count where they appear in API responses and also where they appear in API requests. `tool_result` blocks count in API requests. So when you estimate what tools add to a conversation, include the definitions in `tools`, the `tool_use` blocks in both directions, and the `tool_result` blocks you send. The API's automatic tool use system prompt comes on top of these.